An online auction house's administrator signed in with admin rights and ran her SDK script, yet the script still authenticates with the everyday key her shell startup file loads.

Two environment variables decide this on Claude Platform. While `ANTHROPIC_API_KEY` is set, the SDK and the `ant` CLI use the key and not the token, so it has to be unset first. The admin access token then goes into `ANTHROPIC_AUTH_TOKEN`:

```bash
unset ANTHROPIC_API_KEY

ant auth login --profile admin --admin
export ANTHROPIC_AUTH_TOKEN=$(ant auth print-credentials \
  --profile admin --access-token)
```

In that shell, the SDK and the `ant` CLI send the exported token on every call, whichever profile is active. The token carries the `org:admin` scope, which the Admin API's Workload Identity Federation endpoints require.